`service_tier` and `metadata` can take a new value on any turn of a Claude API message thread (beta), the feature that keeps a conversation on the server so later requests send only new messages. So can `max_tokens`, `stop_sequences` and `stream`. All five are free fields, which means a continue request need not match the create request on them. Other request fields that the message threads documentation doesn't name are free in the same way. Fixed fields such as `model`, by contrast, must stay identical.